A bootcamp student copies a two-line loop beginning with `async for` into a file, hoping to have Claude write a small web server. Run as a script, the fragment doesn't work, and he can't see what he left out.

Python Agent SDK fragments that use bare `async for` or `async with` are illustrative. To run one, wrap the body in `async def main(): ...` and call `asyncio.run(main())`. This complete program does so, using `query()` to send the task to Claude Code:

```python
import asyncio
from claude_agent_sdk import query, ClaudeAgentOptions


async def main():
    options = ClaudeAgentOptions(
        system_prompt="You are an expert Python developer",
        permission_mode="acceptEdits",
    )

    async for message in query(prompt="Create a Python web server", options=options):
        print(message)


asyncio.run(main())
```

`ClaudeAgentOptions` holds the configuration, here a system prompt and a permission mode. The loop prints each message as it arrives, and the last line starts everything.